The reply triage agent was one of three proactive agents that OpusClip's B2B revenue team, which builds its workflows with Claude Code, was actively building toward when Anthropic published its case study on the company. As described, the agent handles inbound replies to campaigns in two ways. It classifies the intent of each reply, and it drafts responses in the voice of each AE, meaning account executive.